# Where the tokens go in browser use

The browser use tool on the Claude API follows standard tool use pricing. Its token consumption has two parts: the overhead of declaring the tools, and a variable amount produced by the results that return to Claude.

The declaration is `browser_toolset_20260801`, a toolset made of member tools. With its default members, it adds about 6,600 input tokens to a request. On Claude Sonnet 5 the number is about 6,670, and on the other supported models it is about 6,610. Those tokens pay for the member tool definitions together with the tool use system prompt that the API includes when tools are present. The membership can be adjusted in either direction. Turning on all four optional members costs about 880 more tokens, while disabling members with `configs` lowers the total. On a supported model other than Claude Sonnet 5, the defaults plus every optional member come to roughly 7,490 tokens.

The variable part depends on what the tools send back. Screenshots and zoom images in tool results are billed as image input. Text results consume tokens too, including accessibility trees, page text, and console or network entries.

Other tools in the same request are a further cost. The computer use tool, the bash tool, the text editor tool and tools that you define yourself each carry their own token costs when used alongside browser use.

Because the published overheads are approximate, two mechanisms give a number for a particular request. The token counting endpoint provides an estimate before sending, and the `usage` field of the response reports the exact count once the request has run.